**Letter to the teams that share our GKE cluster**

Hello all,

Our cluster hosts self-hosted Claude Managed Agents, whose sandboxes rely on GKE's Agent Sandbox add-on. We are moving them from the `v1alpha1` API to `v1beta1`, and part of that work reaches beyond our namespaces.

Most steps stay inside one Claude Managed Agents environment at a time. For each environment, we edit its values file, switch its sandbox chart with its own namespace, Helm release, values files and `--set` options, and update its owner references. Two steps are cluster-wide: a loop that stores every Agent Sandbox object again as `v1beta1`, and a set of `storedVersions` patches that is applied once for the cluster.

Here is the loop. The `-A` flag lists objects in all namespaces, yours included.

```bash
for type in sandboxes.agents.x-k8s.io sandboxclaims.extensions.agents.x-k8s.io \
  sandboxtemplates.extensions.agents.x-k8s.io \
  sandboxwarmpools.extensions.agents.x-k8s.io; do
  kubectl get "$type" -A \
    -o jsonpath='{range .items[*]}{.metadata.namespace} {.metadata.name}{"\n"}{end}' |
    while read -r namespace name; do
      kubectl -n "$namespace" patch "$type" "$name" --type=merge -p '{}'
    done
done
```

If your application uses Agent Sandbox, its objects have to be migrated before we run this, so please tell us when that is done. We may also contact you about a refused patch, because we must resolve the cause of each refusal and rerun the loop until every line ends in `patched (no change)`.

Teams that run Claude Managed Agents sessions should expect disruption. Sandboxes can stop working from the cluster upgrade until the move finishes. We are rehearsing on a staging cluster first and will pick a period with few running sessions for the real move.

Thanks,
Platform engineering